**Get Workspace is a beta endpoint in the Claude API, so I must be required to send `anthropic-beta`, right?**

No. For Get Workspace (`GET /v1/organizations/workspaces/{workspace_id}`), in the beta organization workspaces group of the Claude API, `anthropic-beta` is marked optional. When you do send it, its type is an array of `AnthropicBeta` values. The endpoint accepts a second optional header, `anthropic-version`, which is a string.

This request, for example, sets `anthropic-version` and leaves `anthropic-beta` out:

```bash
curl https://api.anthropic.com/v1/organizations/workspaces/$WORKSPACE_ID \
    -H 'anthropic-version: 2026-10-21' \
    -H "Authorization: Bearer $ANTHROPIC_API_KEY"
```

The `Authorization` header in that command carries the API key as a Bearer token.